**Q: We operate the self-hosted Claude Managed Agents deployment ourselves, so I assumed that once our OAuth server trusts its signing keys, any grant it signs is fine. Can I validate an agent once and skip the rest afterward?**

No. A workload authorization grant is the JWT that the deployment signs and trades for an MCP server access token, and the deployment's users influence what is requested. They create agents, and they choose the MCP server, the scope, and the tenant (`aud_tenant`).

A valid signature therefore doesn't settle whether a particular request should succeed. Your authorization server must make every check on each request: signature, `typ`, `aud`, `exp`, `jti`, the agent's identity, and whether that agent can have the requested `resource` and `scope`.